**Go 1.72.0 and Java 2.63.0: server-evaluated tool permissions**

A Go or Java project that wants the server to evaluate Claude Managed Agents tool calls should check its SDK version first. The typed policy is available from 2.63.0 in Java and from 1.72.0 in Go; below those, either upgrade or construct the request through cURL or `ant`. In Java:

```java
.permissionPolicy(BetaManagedAgentsAutoPolicy.builder().build())
```

In Go, inside the `PermissionPolicy` union:

```go
OfAuto: &anthropic.BetaManagedAgentsAutoPolicyParam{}
```

Both forms select the `auto` permission policy.